**Why does my reviewer care which platform I measured on?** *Claude is Claude, surely. My preserved-thinking migration report opens straight with the break numbers.*

Your reviewer has a point. Availability of the opt-in controls for preserved thinking (the Claude API's check that earlier `thinking` blocks still match the conversation) is set per platform, so a number means little without its context. Defaults also differ by model and by surface, and an unset field can mean that the check is recorded without being applied.

Put the assumptions ahead of the baseline. The opening section of the report records the scope, the traffic classes, the platform and model, the enforcement status, and the quality bar. The break numbers come directly after that.